**Why does a fraction show up as \frac{3}{4} in my emails?**

*I'm not a math person. Claude writes our invoice explanations, and customers see odd codes like `\frac{3}{4}` and stray dollar signs. What is this, and can I turn it off?*

That's LaTeX, a markup notation for math. Claude's latest models use it by default for mathematical expressions, equations and technical explanations, and your emails are showing the markup raw. Ask for plain text in the prompt:

```text
Format your response in plain text only. Do not use LaTeX, MathJax, or any markup
notation such as \( \), $, or \frac{}{}. Write all math expressions using standard text
characters (e.g., "/" for division, "*" for multiplication, and "^" for exponents).
```

Following those rules, three quarters is written 3/4 and two cubed is 2^3.